**Q: I switch between a Mac, a Linux box and a Windows laptop. Where does Claude for Desktop keep the settings for MCP servers on each? I looked on one machine and found nothing.**

Claude for Desktop reads its Model Context Protocol (MCP) server configuration from `claude_desktop_config.json`. The location depends on the operating system:

- macOS: `~/Library/Application Support/Claude/claude_desktop_config.json`
- Linux: `~/.config/Claude/claude_desktop_config.json`
- Windows (PowerShell): `$env:AppData\Claude\claude_desktop_config.json`

If the file doesn't exist, create it yourself at that path. Any text editor will do. With VS Code installed on macOS, this command opens it, with a backslash escaping the space in the folder name:

```bash
code ~/Library/Application\ Support/Claude/claude_desktop_config.json
```

Add your servers under the `mcpServers` key, save the file, and restart Claude for Desktop.